The Code of Conduct for the Anthropic SDK for Rust (GitHub repository anthropics/anthropic-sdk-rust) names five kinds of unacceptable behavior. The first is harassment, intimidation or discrimination in any form. The second covers trolling, insulting or derogatory comments, and personal or political attacks. Public or private harassment is the third, and publishing others' private information without explicit permission is the fourth. The last item is other conduct that could reasonably be considered inappropriate in a professional setting.